Priya runs engineering at a small scheduling startup, and her team is about to build the emails, alerts and in-product messages that tell customers when a booking changes. They have already chosen a notification service and want Claude to help with the work instead of starting from a blank chat each time.

The Knock plugin in the Claude plugin marketplace on claude.com is made for this case. Its listing describes it as "Skills and MCP tools for building notifications with Knock." The plugin has two parts. One is an MCP connection named Knock, which connects to mcp.knock.app. The other is a set of skills, each covering one kind of notification task, such as setup, migration, in-app UI or messaging strategy. Priya can get it from the Knock listing at claude.com/marketplace/plugins/knock, which has an "Add to Claude" link that opens in a new tab.